**Claude Cowork: the steps of a task**

Claude Cowork handles a newly started task in five stages:

1. Claude analyzes the request and creates a plan.
2. It breaks complex work into subtasks when needed.
3. It runs code and shell commands in an isolated environment on Anthropic's servers.
4. It coordinates multiple workstreams in parallel if appropriate.
5. It delivers finished outputs to the session.

Once the outputs are in the Cowork session, the user can preview them and download them.